At a property management firm, a coordinator handles repair requests that land in a team mailbox. She has been copying tenants' messages into Claude by hand to find the ones about a leaking roof.

Claude's Microsoft 365 connector, connected with her work or school account, can search that mailbox directly. It covers shared mailboxes to which the user has delegate access in Microsoft 365. Full-access shared mailboxes count, and so does folder-level delegation, such as being able to see only the inbox of another mailbox. Access follows her existing Microsoft 365 permissions, so the test is simple: if she can open the shared mailbox in Outlook, Claude can search it.

After admin setup is finished and she has connected, she can ask, "Find messages in the repairs mailbox about the roof leak." A personal Microsoft account doesn't include shared mailboxes.